When a law school clinic takes on a new case, a student needs an intake suited to the practice area, one that spots red flags and checks for conflicts. Anthropic's legal-clinic plugin, in the claude-for-legal repository, guides the student through this with `/legal-clinic:client-intake`. Later the client may need an appointment confirmation or a status update written plainly, at a 6th-grade reading level. For that the plugin offers `/legal-clinic:client-letter`, which produces a draft for the student to edit before the supervisor gives approval.